**What makes two inference connections different in Claude Desktop**

Fatima, a cloud engineer, is puzzled: her laptops' profiles and her bootstrap server (the HTTPS endpoint that returns each user's Claude Desktop configuration) name the same inference provider, yet the app waits at launch and won't start sessions.

Claude Desktop 20.24353.0 or later waits for a valid connection from the server when the device's own connection differs from the one that the server last named. The provider is only one point of comparison. Connections differ when they name a different provider, address, region, project, or workspace, for example. A rotated or per-user key can also count as a different connection, and so can an invalid value in the server's connection.

Fatima compares those values on both sides and finds an invalid one in the server's connection. After she corrects it, users have to restart Claude Desktop.